Before his engineers install a database add-on for Claude Code, an engineering manager asks one question: has anyone confirmed who published it? The add-on is the SingleStore plugin in the Claude plugin marketplace, and it carries the database company's name.

The plugin's marketplace listing answers this in its "Developer tier" field, which reads "Verified". The marketplace explains the label this way: "Verified plugins come from developers whose identity Anthropic has verified." The same listing shows the SingleStore plugin as "Made by SingleStore" and describes it as the official SingleStore plugin for Claude Code.

The manager can therefore tell his team that the developer behind the SingleStore plugin has had its identity verified by Anthropic. As worded, the Verified tier is a statement about the developer's identity.